**How to read a `STACK.md` from top to bottom**

In anthropics/oncall-kit, `STACK.md` is the map from capabilities to connections. These steps follow the fictional example in `examples/run1-webshop`, where the file is the product of Phase 0 (Discover) and was written at that phase's gate.

1. **Start with the header.** It tells you when the file was generated, which channel it describes and what did the probing. The example gives 2026-06-02, #checkout-oncall and `oncall-setup`.

2. **Go through the table.** Its columns are Capability, Bound to, Probe result and Notes. Reading across a row tells you what the capability is, which connection or channel supplies it, what happened when the binding was tried, and any detail worth keeping, such as dashboard or repository names.

3. **Read "Gaps", which follows the table.** Check how each entry is resolved, because a gap may be explicitly accepted for now at the Interview (Phase 2). The example has such an entry. No synthetic-checkout probe is connected, so the sitrep (situation report) reports real-traffic signals only, and degradation during quiet hours may be detected late. The entry ends "Accepted for now (Interview, 2026-06-02)."

4. **Finish with "Access posture".** This part states that bindings are read-only and names any exceptions. For the fictional shop it is a single line with an empty exception list:

```
## Access posture

All bindings are read-only except: none.
```